**Removing `Agent` and `TaskStop` from all eval cases**

*Exact command to strip both `Agent` and `TaskStop` from my whole Claude Code plugin eval suite? And how do I confirm it worked?*

From the plugin's root directory, run this in your shell:

```bash
claude plugin eval . --disallow-tools Agent TaskStop
```

The `.` targets the plugin you are standing in, and `--disallow-tools` takes a list of exact built-in tool names, so both tools are removed from every case in the run. For confirmation, check the output, which lists both tools after the text `Removed from Claude's tools in every case`.

Keep the `.` ahead of the flag, since a target placed after `--disallow-tools` is read as one of its values. Removing tools this way needs Claude Code v2.1.299 or later.